An internal analytics chatbot answers questions for a furniture wholesaler's sales, finance, and marketing teams. Its developer pasted every table schema into one file, so a simple question about sales numbers drags billing and campaign schemas into the conversation too.

Agent Skills have a pattern for this case: domain-specific organization. A Skill is a folder of instructions with `SKILL.md` as its entry point. When it covers multiple domains, the content is split by domain, and `SKILL.md` points to each piece.

The reason is that Claude then avoids loading irrelevant context. For a question about sales metrics, Claude only needs the sales-related schemas and can leave finance and marketing data unread. Token usage stays low and the context stays focused. The developer would move each team's schemas into its own file and link each one from `SKILL.md`.